`GET /v1/organizations/analytics/cost`, the cost report in Anthropic's Usage and Cost Analytics API, returns its amounts in cents. An `amount` of 500 therefore represents $5. The unit carries into any calculation built on the report: dividing these amounts by token counts from `GET /v1/organizations/analytics/usage` produces a Claude API rate in cents per token, which must be divided by 100 to be expressed in dollars per token.